**Troubleshooting: an unrecognized tool `error_code` in a Claude Messages API response**

*Symptom.* An application that calls `POST /v1/messages` validates every tool error against one list of four codes. It rejects `output_file_too_large` or `file_not_found` as unknown, or it fails when it reads `error_message` from an error that has no such field.

*Cause.* Each tool result block has its own error type, and the types differ slightly. Four codes are common to code execution, bash code execution, the text editor and tool search: `invalid_tool_input`, `unavailable`, `too_many_requests` and `execution_time_exceeded`. Two of the types add a fifth code, and two add a message.

| Error `type` | Code beyond the common four | `error_message` |
|---|---|---|
| `code_execution_tool_result_error` | none | no such field |
| `bash_code_execution_tool_result_error` | `output_file_too_large` | no such field |
| `text_editor_code_execution_tool_result_error` | `file_not_found` | string or null |
| `tool_search_tool_result_error` | none | string or null |

*Fix.* Keep one set of codes per error type, and treat the message as optional. This Python works on the parsed JSON of the inner `content` object:

```python
COMMON = {"invalid_tool_input", "unavailable",
          "too_many_requests", "execution_time_exceeded"}
CODES = {
    "code_execution_tool_result_error": COMMON,
    "bash_code_execution_tool_result_error": COMMON | {"output_file_too_large"},
    "text_editor_code_execution_tool_result_error": COMMON | {"file_not_found"},
    "tool_search_tool_result_error": COMMON,
}

def describe(err):
    known = err["error_code"] in CODES[err["type"]]
    return err["error_code"], err.get("error_message"), known
```

The call to `.get` returns `None` both when the field is absent, as in the code execution and bash errors, and when a text editor or tool search error sends `error_message` as null.